**Porting a per-session worker from Python to Go**

Moving a self-hosted sandbox entrypoint for Claude Managed Agents (beta) from Python to Go involves three translations. The entrypoint runs an `EnvironmentWorker`, the SDK class that executes tools for a claimed work item and syncs attached memory stores.

*1. Cancellation.* Python wraps the call in a task, `task = asyncio.create_task(EnvironmentWorker(client, workdir="/workspace").handle_item())`, registers `loop.add_signal_handler(signum, task.cancel)` for `signal.SIGINT` and `signal.SIGTERM`, and awaits the task inside `contextlib.suppress(asyncio.CancelledError)`. The purpose is that a stopped container still uploads memory changes. Go expresses this with a context that signals cancel:

```go
ctx, stop := signal.NotifyContext(ctx, os.Interrupt, syscall.SIGTERM)
defer stop()
environments.NewEnvironmentWorker(client, environments.EnvironmentWorkerOptions{Workdir: "/workspace"}).HandleItem(ctx, environments.HandleItemOptions{})
```

*2. Sync options.* A Python worker that syncs every 10 s and only logs would-be deletes passes `memory_sync_interval=10, memory_sync_deletions="log_only"`. The Go equivalent adds these fields to `environments.EnvironmentWorkerOptions`:

```go
MemorySyncInterval:  10 * time.Second,
MemorySyncDeletions: environments.MemorySyncDeletionsLogOnly,
```

Go replaces the strings with constants. `environments.MemorySyncDeletionsEnabled` is the zero value, so omitting the field gives the default behavior: a file is removed from the store once a later sync confirms it is still missing locally. The `Disabled` variant never removes anything from the store. None of these modes alters uploads or downloads.

*3. The off switch.* Python's `memory_sync_interval=None` becomes a negative duration in Go. Either value turns memory support off completely, with no download and no sync. A session that has stores attached then runs without them while its system prompt continues to describe them, so carry this setting over only if the worker's sessions never attach a store.